**Does `ant` remember its access token between commands if I pass federation flags?**

*I assumed the first call caches it, like most CLIs.*

Only a federation profile caches the access token between commands. The `ant` CLI also accepts Workload Identity Federation settings for Claude Platform as `--federation-rule`, `--organization-id`, `--service-account-id`, and `--identity-token-file` flags, or as environment variables, but with either of those every command exchanges the identity token again.

That repeat exchange can fail. By default, Anthropic accepts an identity token that has a `jti` claim only once, and GitHub Actions tokens carry that claim. A second command presenting the same token is rejected. Any workload that runs more than one `ant` command should use a federation profile.